`response.usage` is the usage information that comes back with a Claude API response. When an application logs it for every request, three quantities that would otherwise be guessed become measurements: the prompt cache hit rate, the split between input and output tokens, and spend on thinking tokens. Reading those logs adds no API cost. For a cost optimization pass, a representative day's worth of entries is the sample to profile, and it is worth checking whether such logs exist before ranking any savings on estimates.